How much of a tool result can be kept when an agent calls a Model Context Protocol (MCP) server? For teams that run Claude Managed Agents on their own infrastructure, the answer is as much as 8 MiB. That is the upper bound on what the self-hosted Claude Managed Agents server stores for an MCP tool result, and responses beyond that size are refused.